**I forked a Remote Control session on claude.ai and the fork says it couldn't be started. Did I just lose my original conversation?**

Your original session is still running. A fork of a Remote Control session made from claude.ai runs on your machine as a Claude Code background session, and here Claude Code couldn't finish starting that background session. The notice shows up in the transcript of the fork:

```text
This forked session could not be started. Fork the conversation again to retry.
```

Return to the session you forked from, wait until it is idle, and fork it once more.